**I've got three keys on hand: Admin, workspace Developer, and an org-scoped service account key. Which one can create `anthropic_service_account`?**

None of the three. On the Claude API, the endpoints behind service accounts, workspace service accounts, federation issuers, federation rules and federation rule workspaces need a token with the `org:admin` OAuth scope. The Anthropic Terraform provider therefore can't manage them with an Admin API key, a workspace-scoped Developer API key, or a personal or service account key scoped to the organization.

Use a federation profile whose rule has `org:admin`, or a login made with `--scope org:admin`.

That token has limits as well. Some changes still need the Claude Console, and one of them is managing a federation rule that itself grants `org:admin`.